**An MCP server connected late. Will I hear about its prompts?**

*One of my MCP servers finishes connecting after the session has already started. My TypeScript Agent SDK app shows a command list, and I want that server's prompts in it.*

On Claude Code v2.1.281 or later, you will. Claude Code emits `SDKCommandsChangedMessage` (`type: "system"`, `subtype: "commands_changed"`) when an MCP server's prompts join or leave the command list, and a server that finishes connecting after session start is one such case. This is the same message that announces other mid-session command changes, such as newly discovered skills. Its `commands` array holds the full updated list, so replace the list you cached.